**Endpoint-managed settings in Claude Code**

Endpoint-managed settings is the collective name for two ways of delivering Claude Code managed settings: MDM or OS-level policy, and the file-based `managed-settings.json`. The name reflects where the policy lives, which is on the developer's device. The contrasting category is server-managed settings, a policy that Claude Code fetches, delivered from the claude.ai admin console or a self-hosted Claude apps gateway.